**`AgentDefinition(description, prompt, tools)`**

`AgentDefinition` describes one subagent in the Claude Agent SDK for Python. Its `description` states what the subagent does and when to use it, `prompt` contains the subagent's instructions, and `tools` lists the tools it has. The example defines an expense escalator whose single tool is `check_policy` from an MCP server registered under the name `expense`.

```python
from claude_agent_sdk import AgentDefinition

escalator = AgentDefinition(
    description="Escalates over-limit expenses to a manager. Use when the submitted amount exceeds the policy limit for its category.",
    prompt="You escalate over-limit expenses. Draft a one-line note to the manager: include the amount, the category, and how far over the limit it is.",
    tools=["mcp__expense__check_policy"],
)
```